**Delete: what it removes and what it leaves in Google Cloud**

**Delete** in the Claude Console and the External Storage delete in the Admin API have the same reach: both remove only Anthropic's record of a Google Cloud Storage bucket registered for customer-owned storage. That feature belongs to Enterprise Frontier Safeguards, which is in beta. The Console names the record a storage destination, and the API names it an External Storage. Neither route removes the bucket itself or the grants that give Anthropic access, and both stay in your Google Cloud project.